A used-car valuation bot on Claude Haiku 4.5 finishes a price lookup, and the buyer then asks about a different vehicle. The developer's capacity estimate leaves out reasoning at this point, on the theory that the API has stripped it, yet the measured total comes out higher.

The estimate misses the fresh reasoning. A new `user` turn outside the tool use cycle leads Claude to generate a new thinking block and continue from there. That block belongs to the current `assistant` turn, and it counts toward the context window. What the Claude API strips on Claude Haiku 4.5 is only the previous thinking, from the completed lookup. The estimate should include every other earlier block, the buyer's new message, and room for the new thinking block as well as the visible reply.